**Q: I've run batch generation pipelines before. How does social-content-engine handle a single failed Canva design? Rerun the whole batch?**

No, only the broken one. When a design in a batch fails through a job error, an expired preview URL or a rendered placeholder, the social-content-engine skill in Anthropic's small-business plugin tells Claude to regenerate just that design with the correct `asset_id`. Claude then re-exports and re-verifies it. The failure is meant to be caught during the skill's Step 6 verification, and the batch is presented only once every design has a permanent, verified preview.

If the second attempt also fails, Claude is told to ask the owner whether to skip the design, swap the template or try a different photo.